# Decision guide: wait, or fix something? (TypeScript MCP tutorial client)

This guide covers the TypeScript chatbot client from the Model Context Protocol (MCP) "Build an MCP client" tutorial, which starts an MCP server and lets Claude use its tools. Find what you see, then take the matching action.

**The first query is slow and no error has appeared: wait.** An initial response can need up to 30 seconds, because the server is initializing, Claude is processing the query, and tools are executing. This is expected behavior. Leave the process running during that period, and expect subsequent responses to be typically quicker.

**The problem lies in the build.** `Error: Cannot find module` calls for a look at the build folder and confirmation that TypeScript compilation succeeded.

**The problem lies in launching the server.**
- For `spawn uv ENOENT` or `spawn node ENOENT`, ensure that the `uv` or `node` command is available.
- For `Connection closed`, inspect the server path, then run the server command directly and see whether it starts.

**The problem lies in a tool call.**
- After `Tool execution failed`, verify that the environment variables which the tool requires are set.
- After `TypeError`, make sure the tool arguments have the correct types.

**The problem lies in access to the Anthropic API.**
- `No ANTHROPIC_API_KEY found` points to the `.env` file and the environment variables.
- `BadRequestError` means confirming that you have enough credits to access the Anthropic API.

Two messages involve environment variables and are easy to confuse. `Tool execution failed` concerns variables that a tool needs, while `No ANTHROPIC_API_KEY found` concerns the key that the client needs in order to query Claude.